Opening the Claude Console on Claude Platform on AWS depends on one IAM action. Holders of `AnthropicFullAccess` already have it, because `aws-external-anthropic:*` matches it. Holders of `AnthropicLimitedAccess` have it only when that policy's condition is met. A custom policy is another route and spells the action with the service prefix. The action is `AssumeConsole`, written `aws-external-anthropic:AssumeConsole` in a policy.